A developer at a corporate finance tool wants an agent to build cash-flow models. He has a one-line request ready and wonders whether that is enough for the agent to keep revising until the work is good. His analysts' standards currently live in a shared notes page.

For an outcome in Claude Managed Agents (beta), the request alone isn't enough: a rubric is required. An outcome defines the end result and how its quality is measured, and the rubric is the measuring part. It is a markdown document describing per-criterion scoring, which an automatically provisioned grader applies to the finished artifact.

Headed sections with bullet-point criteria work as the format:

```markdown
# DCF Model Rubric

## Revenue Projections
- Uses historical revenue data from the last 5 fiscal years
- Projects revenue for at least 5 years forward

## Output Quality
- All figures are in a single .xlsx file with clearly labeled sheets
```

He passes this in the `rubric` field of the `user.define_outcome` event.